**Archiving a Bedrock agent from Go, where no delete call exists**

A Go developer looking for a way to delete an agent in the beta Bedrock namespace of anthropic-sdk-go won't find one, since that resource stops at creating, getting, updating, listing and archiving. Archiving is a POST to /v1/agents/{agent_id}/archive, and it hands back the agent as `*anthropic.BetaManagedAgentsBedrockAgent`. The call to write is `client.Beta.Bedrock.Agents.Archive`.

```go
var body anthropic.BetaBedrockAgentArchiveParams
agent, err := client.Beta.Bedrock.Agents.Archive(ctx, agentID, body)
```